`switch_tab` is the Claude Messages API browser tool that makes a chosen tab the active tab. Its input, `BrowserSwitchTabInput`, has one field, a required `tab_id` string naming the tab to switch to. The active tab matters because it is the tab that actions without a `tab_id` apply to.

```
BrowserSwitchTabInput
  tab_id: string
```